**I'm new to Claude plugins and trying to work out when the Rome2Rio one would come in handy. Am I right that it's meant for quick decisions while traveling as well as for planning ahead?**

Yes. The Rome2Rio listing in the Claude marketplace names three situations for the plugin, and making on-the-go decisions is one of them. The other two are comparing transport modes, for example weighing a train against a bus or a flight, and mapping a complex itinerary. In all three cases, the listing says, Rome2Rio makes it easy to understand your options and choose the best way to get there. That claim about ease is the listing's own description of the plugin.